Sharing an element chart outside the privilege circle can waive privilege, since the chart takes on the privilege and confidentiality status of the documents it was built from. A notice at the top of the spreadsheet, next to the work-product header in the first row, gives this warning. It also asks that the chart be kept with the matter's privileged files, that distribution be decided deliberately, and describes the chart as an unfiled, unserved draft for attorney review. Claude is told to add it by `/claim-chart`, a skill in the litigation-legal plugin of Anthropic's claude-for-legal repository.